Forty turns into a refactoring job, a coding agent on the Claude API is still carrying file listings and test output from the start of the run, along with reasoning about bugs it has already fixed. The developer has begun writing a function to strip old entries from the transcript. She does not want the conversation rewritten as a summary.

Context editing is the pattern for this. It targets context that goes stale over many turns, such as old tool results and completed thinking. Tool results and thinking blocks are cleared according to configurable thresholds, so the developer adjusts those thresholds to control when clearing happens.

Nothing is summarized in the process; the transcript stays lean through pruning. That separates context editing from compaction, which condenses earlier context into a summary when a conversation nears the context window limit. Context editing operates within a single session.